**Q: I assume viaNexus vAST works like many data APIs I've used, with a long-lived API key that I paste into my agent's config. Correct?**

That assumption is mistaken. viaNexus vAST, the technology behind the viaNexus financial data MCP server in the Claude marketplace, replaces static API keys with short-lived, scoped tokens. Its machine authentication is built on OAuth 2.0 (PKCE) with signed software statements, an approach viaNexus labels "Fintech-Grade Machine Auth." Each token lasts a short time and is limited in scope, unlike a fixed key. According to viaNexus, this design eliminates credential leaks in production AI workflows.